The client-report skill in Anthropic's anthropics/financial-services repository asks for both consistency and tailoring in client performance reports. Reports should be consistent across clients, which it achieves by using a standard template. The level of detail, however, is matched to the client: "some want every holding, others want a one-page summary".